# Worked Example: From Prompt to Extracted Plan with the Claude Agent SDK (Python)

The goal is an engineering restructuring plan for TechStart Inc, the fictional startup in the Claude Cookbook's "chief of staff agent" notebook (published September 12, 2025). The agent runs in plan mode, so it plans and executes nothing.

**Step 1: pick the model and supply the facts.** The notebook selects `claude-opus-5-5` because Opus excels at complex planning. Claude Opus 5.5 prefers explicit information, so the prompt lists the company numbers and rules out clarifying questions.

**Step 2: control the output.** The prompt forbids file-saving tools and asks for the whole plan inside XML tags, which makes extraction reliable. A shortened version:

```python
MODEL = "claude-opus-5-5"
PLAN_PROMPT = """Restructure our engineering team for AI focus.
- Current engineering team: 25 people (Backend: 12, Frontend: 8, DevOps: 5)
- Monthly burn rate: ~$500K, Runway: 20 months
- Senior Engineer compensation: $180K-$220K + equity
Wrap your ENTIRE plan inside <plan> </plan> XML tags in your response.
Do NOT use Write, Edit, or any file-saving tools.
Use the company context provided above - do NOT ask clarifying questions"""
```

**Step 3: run, collect and extract.**

```python
import re
from claude_agent_sdk import ClaudeAgentOptions, ClaudeSDKClient

plan_content = []
async with ClaudeSDKClient(
    options=ClaudeAgentOptions(
        model=MODEL,
        permission_mode="plan",
        cwd="chief_of_staff_agent",
        setting_sources=["project"],
    )
) as agent:
    await agent.query(PLAN_PROMPT)
    async for msg in agent.receive_response():
        if hasattr(msg, "content"):
            for block in msg.content:
                if hasattr(block, "text"):
                    plan_content.append(block.text)

text = "\n".join(plan_content)
match = re.search(r'<plan>(.*?)</plan>', text, re.DOTALL)
final_plan = (match.group(1).strip() or None) if match else None
```

Text blocks from the stream are the first choice since they come directly from the response. Missing tags or empty content leave `final_plan` as `None`. That outcome is possible, because the agent may save with the Write tool regardless of the instructions.